`@zoom/appssdk` is the NPM package of the Zoom Apps SDK, which provides JavaScript APIs for web apps running in Zoom's embedded browser. The zoom-apps-sdk skill in the partner-built Zoom plugin, found in the anthropics/knowledge-work-plugins repository, recommends version `^0.16.26` of this package for new projects. That range matches the SDK version the skill lists for Zoom's `zoomapps-sample-js` Hello World sample.